The in-house cost tracker of a customer chat widget prices every request marked `speed: "fast"` at the premium rate. In July 2026 its totals came out above the real bill, and nothing in the error logs explained why. The widget calls `claude-opus-4-6`.

Fast mode, the faster and premium-priced option requested with `speed: "fast"`, was removed for Claude Opus 4.6 on June 29, 2026. The removal was quiet: such requests did not return an error. They ran at standard speed and were billed at standard rates, so the tracker was charging for something that no longer happened.

The tracker should read the response rather than the request, because the `usage.speed` field reports the speed that was actually used. If the widget still needs quicker answers, continuing with fast mode required migrating to Claude Opus 4.8.